**Q: If an agent is pinned and I also add an organization-wide entry in the Claude Tag gateway sample, I'd expect the pin to win. Does it?**

It does. The Claude Tag custom gateway sample (anthropics/claude-tag-wif-gateway-sample) maps verified tokens to principals, the identities in your own system, in a fixed order of precedence:

1. Exact pins of agent subjects under `principals`.
2. The `organization_principals` entry, keyed by your organization's subject prefix.
3. `channel_principals`, keyed on the token's `slack_channel_id` claim.

A pinned agent therefore keeps its own services even when the organization entry would also match its subject. The organization entry in turn takes precedence over any channel mapping.